Claude needs to learn what a tool returned, which request the output answers, and whether the call failed. A Ruby Model Context Protocol (MCP) client following the MCP client tutorial packs these into one hash per tool call: the output text goes in `content`, the request's `id` goes in `tool_use_id`, and the MCP result's `isError` flag is copied into `is_error`. The complete shape is `{ type: "tool_result", tool_use_id: tool_use.id, content: result_text, is_error: is_error }`, a block of type `tool_result`.